**Warnings for malformed rules and unknown tool names**

`Invalid permission rule "..." was skipped: Malformed Tool(content) rule` is the configuration warning Claude Code shows for a permission rule that isn't a well-formed `Tool(content)` rule. The quoted part holds the rule, and Claude Code skips it. A related warning, `matches no tool · check for typos`, appears when a name matches no known tool. It can also be worded `matches no known tool — check for typos`.